**The `Anthropic\Core\Exceptions` namespace in PHP**

`Anthropic\Core\Exceptions` contains the Anthropic PHP SDK's exceptions for Claude API HTTP error statuses. `BadRequestException` is a 400, `AuthenticationException` a 401, `PermissionDeniedException` a 403, `NotFoundException` a 404, and `ConflictException` a 409. `ContentTooLargeException` is a 413, `UnprocessableEntityException` a 422, and `RateLimitException` a 429. `GatewayTimeoutException` and `OverloadedException` correspond to 504 and 529, while `InternalServerException` catches every 5xx.

```php
try {
    // call the Claude API
} catch (\Anthropic\Core\Exceptions\AuthenticationException $e) {
    // 401
} catch (\Anthropic\Core\Exceptions\InternalServerException $e) {
    // any 5xx
}
```